Access to the Enterprise Frontier Safeguards beta through accepting the terms on Claude Platform is limited to organizations that process no protected health information (PHI), so a company has to state which organizations qualify. The statement is usually part of creating or linking an organization, and Anthropic stores it as the no-PHI record. All of this takes place in the Verification Portal at portal.anthropic.com.